`anthropic_quickstart` and `anthropic_cookbook` are the two metadata keys in `agents/sandbox-demo.md`, the agent file of the claude-quickstarts Docker self-hosted sandbox demo.

```yaml
metadata:
  anthropic_quickstart: self-hosted-sandboxes/docker
  anthropic_cookbook: claude-quickstarts/self-hosted-sandboxes
```

The first key names the example within the quickstart. The second tells Anthropic which quickstart the agent came from. Comments in the file mark each of the two as safe to remove.